The direct route to Anthropic is the path that a Claude Enterprise MCP tunnel client takes when it has no forward proxy address. While you move a running tunnel stack onto an HTTP forward proxy, ask your network team to leave that route open. A client that lacks the address still passes the Verify connection checks, then loses its connection once the egress policy or the network team shuts the route. Wait for the client's `doctor` command to confirm that it uses the forward proxy. On Docker Compose, run it in the deployment directory:

```bash
docker compose exec tunnel-client /tunnel-client doctor --config /etc/tunnel-client/config.yaml
```